**Q: New Claude for Government deployment. Package installs in Cowork fail, and so do web page fetches. We haven't touched the network settings yet. What's wrong?**

The untouched setting is the likely cause. When the **Allowed network hosts** list on the Config page is empty or unset, package installs and page fetches from the Claude Desktop tools that it governs fail. Those tools include Cowork shell commands and the web fetch tool in Chat and Cowork. Add the hosts you need as exact hostnames or as wildcard patterns like `*.example.com`.

Older clients have an exception. On Claude Desktop versions earlier than 2.37337.0, those tools can still reach the Claude for Government service address. They can also reach the host of your telemetry collector, if you have set a **Telemetry endpoint** on the Config page.